Three hundred sofas need new product descriptions, and a furniture retailer's Claude Fable 5.2 agent writes forty, then says it will wait in case the copy editor wants a different direction. The developer wants it to press on but still check before overwriting the live catalog.

Anthropic's "Finishing work" system prompt text covers both needs. Three excerpts show how:

```text
Please avoid stopping while you still owe work the user asked for. Be persistent and do not stop unless needed.
```

```text
If you notice yourself inviting the user to redirect you or offering to wait, instead proceed on the next part of the task.
```

```text
This does not override the need for confirmation on risky or destructive actions.
```

The first is the opening request for persistence. The second targets the offer to wait. The last keeps confirmation in force. Claude Fable 5.2 asks less often with this text, so the retailer's app should still gate the overwrite itself.